A client moved an old brokerage account over years ago, and nobody has a record of what she paid for some of the shares. Her advisor wants to know how a proposed sale of those shares will show up in the tax column. In the draft rebalance plan produced under the portfolio-rebalance-review skill of Claude for Financial Advisors, the Est. Tax Impact cell for a lot without cost basis reads exactly "— cost basis not available". The skill tells Claude never to put an estimate there. The gap also carries into the plan's totals. Any total that would need the missing figure, such as estimated realized gains/losses, has to say which rows it leaves out. The advisor can then see that the total is partial and which trades it does not include.